Moving a news-digest service to a newer Claude model, an engineer changes the model name in the request and copies over the reasoning-depth value that tested best on the old model. He assumes the same label buys the same amount of thinking.

The Claude API gives no such assurance. Default effort differs by model, and the token allocation behind each effort level can change between models. A value of `output_config.effort` that was right for the previous model is therefore not a measured choice for the new one.

After the migration he should run a fresh effort sweep instead of carrying the level over. He looks up the new model's own default effort and starts from there, replaying his saved sample requests at the levels that the new model accepts with his `thinking` setting. The new pass rates and costs determine the level he ships.